**`enabled_saffron`**

`enabled_saffron` is the update type for an organization's memory setting in the Compliance API activity feed, served by `GET /v1/compliance/activities`. It appears as an entry in the `updates` array of a `claude_organization_settings_updated` activity. The entry's `current_value` gives the memory setting after the change and `previous_value` gives it before. Both are optional, and each is a boolean or null.

```json
{ "type": "enabled_saffron", "current_value": true, "previous_value": false }
```